One trader on a desk cannot connect while his colleagues can, and the systems engineer wants to know whether he changed a setting or is running old configuration. The Claude for Office add-in's error paste, copied from its connect-failed screen, answers both questions, as the `debug` command of Anthropic's claude-for-msft-365-install plugin explains. The `Request:` block lists values actually sent and the `Manifest params:` block lists values the deployed manifest carries. Both use the same snake_case keys, so the engineer can diff them directly. A difference means the user typed override values into the form; a match means the manifest values went through unchanged. Next comes the `m` key under `Manifest params:`, which is the version tag, for example `unified-1.0.0.11`. When it is below the version last uploaded, the trader is on a stale manifest.